The Socket MCP server, a plugin in the Claude marketplace built on the Model Context Protocol (MCP), lets users audit software packages without leaving a conversation with Claude. Its listing names npm, PyPI and Cargo as package sources that it covers and adds "and more," without spelling out the others. The listing also claims that the audits need zero setup.